To prevent Claude Code subagents from passing work to subagents of their own through the `Agent` tool, allow just one layer beneath the main conversation by using the value `1`. To permit exactly one extra hop, use `2`: first-layer subagents may delegate, while those they spawn cannot delegate onward with that tool. Either number goes in the environment variable `CLAUDE_CODE_MAX_SUBAGENT_SPAWN_DEPTH`, which can be set under `env` in `settings.json`, as in this two-layer example:

```json
{
  "env": {
    "CLAUDE_CODE_MAX_SUBAGENT_SPAWN_DEPTH": "2"
  }
}
```